**Q: What comes back when I give the Commercial Counsel plugin a vendor contract to review?**

You get a deviation-by-deviation memo that compares the contract with your team's playbook, meaning the contract positions the plugin learned during setup. The memo includes specific redline language and a named approver. In the Commercial Counsel plugin of Anthropic's claude-for-legal repository, you run the review command on a contract file. The README's example is:

```
/commercial-legal:review vendor-msa.pdf
```

The same command handles vendor agreements, NDAs and SaaS subscriptions. Like every output of the plugin, the memo is a draft for attorney review and not a legal conclusion.